**Relevant snippets of research papers inside Claude**

Sometimes a researcher wants the most relevant passages of scientific papers brought into their work with Claude. Snippets of that kind are what the Scholar Gateway by Wiley connector supplies, and the access it gives is authenticated. It belongs to the set of connectors that Claude for Life Sciences offers for research and discovery work.